# Comparing the three in-app cloud sign-ins in Claude Code

Under an Enterprise Admin Console connection, Claude Code in the terminal can sign a developer in to the organization's cloud provider from inside the app. The three in-app sign-ins send different values to different hosts. The Workforce Identity and Entra ID rows describe Claude Code 2.1.345 and later.

| In-app sign-in | Destination | What Claude Code sends | What it receives |
| - | - | - | - |
| Workforce Identity, first exchange | Your identity provider | The sign-in's authorization code and refresh token | An ID token |
| Workforce Identity, second exchange | Google, at `sts.googleapis.com` | The ID token, your **Workforce Identity audience**, and your **Workforce Identity billing project** | A Google Cloud access token |
| Entra ID | Microsoft, at `login.microsoftonline.com` | Your **Entra ID tenant ID** and **Entra ID client ID**, the authorization code or device code, and the refresh token | An access token for Azure AI services |

If **Workforce Identity billing project** is empty, Claude Code sends your **GCP project ID** in its place.

In-app Google sign-in uses a different Google host, `oauth2.googleapis.com`. Claude Code sends that host the authorization code and tokens of the Google sign-in, together with your **Google OAuth client secret**.

The access token from Workforce Identity or Entra ID sign-in travels further, again in Claude Code 2.1.345 and later. Because it signs model requests, it goes to your cloud provider, or to the provider's base URL when you set one. It also goes to your OpenTelemetry collector when **Collector authentication** is **Reuse the inference credential**.